**Q: Packaging questions about Anthropic's TypeScript Bedrock SDK: can it be installed straight from GitHub, and can I import its `package.json`? Someone told me both are recent additions.**

Only one of them is from the 1.x line. Installing the package directly from GitHub was allowed early on, in version 0.5.0 of `@anthropic-ai/bedrock-sdk`, dated 2023-11-21. Support for importing `package.json` from each package came about three years later, in version 1.3.0, dated 2026-12-09. If importing `package.json` is what you need, check whether your installed version is older than 1.3.0, because that is the release that added it.